A bootcamp instructor restarts the travel demo between classes and notices that the remembered details of the demo travelers are back in place each time. He also wants to show students where the portal's home and occupancy data are served.

Both answers sit in the API folder of the ACME Travel example in Anthropic's anthropics/commerce-agents repository. `api/main.py` is the storefront host. It includes the itinerary extension and an `InMemoryMemoryStore`, and `MemorySeeder` refills that store from `data/memory-seed.json` on boot, which explains what he sees after every restart. To change what the store holds at startup, that seed file is the one to look at.

The portal side is in `api/merchant.py`, which provides the `today` block on `/overview` and the `/occupancy` read. Those two files give his class a short reading list for the host and merchant routes.